**Why a `/v1/messages` route can also forward `/v1/messages/batches`**

A gateway rule that checks only how a path begins lets through the paths underneath it:

```
/v1/messages
/v1/messages/batches
```

A rule written for the first line also forwards the second. When locking an LLM gateway down for the Claude Office add-ins (Claude for M365), keep two things in place. The browser's CORS `OPTIONS` preflight carries no token and still needs an answer on every required path. Routes also need to match each endpoint's full path, with any `gateway_url` portion such as `/bedrock` included and nothing varying except brace-marked parts like `{model-id}`.